# How to lock a setting for a whole tenant in Claude for Government

A lock stops lower levels of the Claude for Government Config chain from changing a setting. Locks can be placed on the tenant Config page or at either of the two group levels (tenant-wide group settings and organization group settings). These steps cover the tenant case.

1. Check whether a lock is needed. A setting that only a tenant administrator can set doesn't require one.
2. On the tenant Config page, expand the setting.
3. Choose **Must use this value**.
4. Save.

## What changes after saving

A lock on the tenant page reaches every person in the tenant. The setting turns read-only for all organizations and for both group levels, where it appears marked **Locked by** the tenant level.

Values that lower levels saved earlier are ignored for as long as the lock stands, but they aren't gone. Suppose an organization had set its own list of network hosts before the tenant locked that setting. Its members get the tenant's list during the lock, and the organization's list applies again once the lock is removed. Before removing a lock, expect those earlier values to return.

## A lock that the tenant can't remove

Some settings read **Locked by Anthropic**. That label means Anthropic applied the lock at the application level, and nobody in the tenant placed it. It marks features that aren't available in Claude for Government. Changing or unlocking such a setting is something only Anthropic can do.